**What triggers OpenTelemetry spans from the `anthropic` gem?**

*Staging shows Claude calls on our trace dashboard, but a small Ruby script using the same gem shows nothing. What's the script likely missing?*

Check whether the script registers an OpenTelemetry tracer provider. The Anthropic Ruby SDK supports OpenTelemetry tracing, and the condition is that your application has registered such a provider. When it has, the SDK emits a span, a trace record of one operation, for each request that it sends. Also confirm that the script is set up to send those spans to your observability platform, since emitting spans and delivering them to a dashboard are separate parts of the setup.